Service tiers on the Claude API are available only on select models. On the Messages API, the supported models are Claude Fable 5, Claude Opus 4.8, Claude Opus 4.7, Claude Opus 4.6, Claude Opus 4.5, Claude Sonnet 4.6, and Claude Haiku 4.5. The feature is legacy, and its Priority Tier, which prioritizes requests over all others, works only for organizations with an existing commitment, since commitments are no longer sold.